The Claude Cookbook guide "The one-liner research agent", published on September 12, 2025, sets up a Python research agent on the Claude Agent SDK in three steps. First, install the dependencies:

```
pip install -U claude-agent-sdk python-dotenv
```

Next, place the API key in a `.env` file:

```
ANTHROPIC_API_KEY=your_key_here
```

Finally, load the environment variables in Python:

```python
from dotenv import load_dotenv
load_dotenv()
```

The `claude-agent-sdk` package provides the SDK, and `python-dotenv` reads the `.env` file.